**Q: Sanity check before I write this: Zoom Cobrowse JWTs get signed on the backend with the SDK Secret, and the API Secret plays no part in signing?**

That's right on both counts. A Zoom Cobrowse SDK JSON Web Token (JWT) is signed with the SDK Secret, not the API Secret. The Zoom plugin for Claude, in Anthropic's knowledge-work-plugins repository, shows the signature in its cobrowse get-started guide:

```javascript
HMACSHA256(
  base64UrlEncode(header) + '.' + base64UrlEncode(payload),
  ZOOM_SDK_SECRET
);
```

The header and payload are each base64url-encoded, joined with a period, and passed to HMAC-SHA256 with `ZOOM_SDK_SECRET`. The guide marks one rule as critical: signing must happen server-side to protect the SDK Secret. The API Secret has a different job, which is optional REST API authentication.